**Q: New to tool use. If I force a tool, what does the response look like? Do I have to supply the arguments myself?**

Claude fills in the arguments. When you force a tool through the Claude API's `tool_choice` parameter, the response has `stop_reason` set to `tool_use` and contains a `tool_use` block with the tool's `name` and an `input`.

For example, `claude-haiku-5-5` was sent the tweet "Holy cow, I just made the most incredible meal!" with `tool_choice={"type": "tool", "name": "print_sentiment_scores"}`. The Python SDK returned this block:

```python
ToolUseBlock(id='toolu_01...', input={'positive_score': 0.95, 'negative_score': 0.02, 'neutral_score': 0.03}, name='print_sentiment_scores', type='tool_use')
```

Claude Haiku 5.5 may put thinking blocks before the `tool_use` block, so find blocks by type rather than position. Claude Opus 5.5, Claude Sonnet 5.5 and Claude Fable 5.1 reject forced `tool_choice` with a 400 error.